Shrinking `maxTokens` can invalidate the thinking budget on a Claude model that predates 4.6. A budget of 2048 fits under a `maxTokens` of 4000 but not under 2048, because the budget must stay strictly below that cap. The budget can be cut only as far as 1024, which means `maxTokens` has to exceed 1024 for budgeted thinking. In the Claude API Java SDK, the budget is the argument to `budgetTokens` on `ThinkingConfigEnabled`, a form meant for these older models.

```java
.maxTokens(4000L)
.thinking(ThinkingConfigEnabled.builder().budgetTokens(2048).build())
```